`/compact [instructions]` and `/context` are Claude Code CLI commands for managing the context window without leaving the session. `/compact` replaces the conversation history with a summary, and the optional instructions focus that summary on what you specify. `/context` is for inspection, showing what is currently consuming context. A third command, `/clear`, starts fresh with an empty context instead of summarizing.